A board game publisher keeps separate Claude workspaces for its rulebook team and its marketing team. One Python job serves both, using a service account key scoped to the whole organization. The developer can't see how a given call indicates which team's workspace it belongs to.

A request header does this. When the Anthropic Python SDK authenticates with a personal or service account key scoped to the organization, set the workspace ID in the `anthropic-workspace-id` request header. Calls for rulebook edits carry the rulebook workspace's ID, and calls for ad copy carry the marketing workspace's ID.

The Python SDK has a per-request option for selecting the workspace, described under "Select a workspace" on the Developer API keys page. That fits a job whose target workspace differs from one call to the next.